**Continuing a response that stopped at a limit (Anthropic Java SDK)**

A Java application whose API response stops at a limit can continue that response through the resumption beta. The caller sends the beta value `resumption-2026-10-08` and turns on the option named `resumption`. To control how long the server keeps working on a request, the parameter is `server_timeout_minutes`. Both capabilities arrived together in anthropic-sdk-java 3.27.0 on 2026-12-22.